**If I snap a whiteboard photo or attach a PDF on my phone during Remote Control, does the session on my computer actually get it?**

It does. In Remote Control, where the Claude app drives a Claude Code session on your machine, attachments reach the local session, with photos and other files handled differently. Claude sees a photo directly as part of your message. Claude Code also stores each photo under `~/.claude/uploads/` and gives Claude the saved path, which lets Claude copy the image into files it creates. For anything that isn't a photo, your PDF included, Claude Code downloads the file to your machine and passes it to Claude as an `@` file reference.